Letting clients concentrate on the nuances in their data, by removing the parts of research that consume the most time, is the vision behind Quillit, Civicom's qualitative research product that uses Claude. The person who described this goal of simpler and faster research, in Anthropic's case study on the product, was Quillit Product Manager Jason Deniega.